**Q: I had picked Opus 5.5 with a high effort level in Claude Code. Now I'm on Opus 5.6 at medium. Is my config corrupted?**

Nothing is corrupted. Claude Code 2.1.354 (December 21, 2026) moved Opus 5.5 and Sonnet 5.5 picks saved to your account over to 5.6. On Enterprise, the move happened only once an admin allowed it. Model IDs written in settings were left as they were.

That release also started effort at medium on Opus 5.6 and Sonnet 5.6. An effort level or auto-compact window saved for Opus 5.5 or Sonnet 5.5 did not carry over, so you set each one again with `/effort` or `/autocompact`. If you prefer the earlier Opus, this command takes you back:

```text
/model claude-opus-5-5
```